An agency assistant uploads a reference image named "alex_intro.png" and asks Claude for a talking-head ad, with no description of who is pictured. Which pronoun should introduce the spoken line?

The QuickDesign skill in the anthropics/claude-plugins-community repository tells Claude to default to the gender-neutral `The person says: "..."` when uncertain. `She says: "..."` or `He says: "..."` is used only when the reference image or the user's brief makes the gender unambiguous, for example a brief that says "woman in glasses" or "my female avatar". The filename does not count as evidence: the skill says never to infer gender from filenames or first-name guesses, since "alex_intro.png" might be male or female.

The skill's reason is that reference images are user-supplied and could be male, female, neutral or even non-human. Hardcoding `He says` is a real bug when the reference is a woman.